After each tool call, a shipment-tracing agent on Claude Opus 5.5 recaps everything it has learned so far. The developer at the freight broker likes the readable logs but cannot see why twenty-step jobs cost so much.

Lengthy output is paid for more than once. First, output tokens cost five times as much as input tokens on Claude Opus 5.5, and the same ratio holds for Claude Haiku 5.5, Claude Sonnet 5.5, Claude Fable 5.2, and Claude Fable 5.1. Second, in an agent loop whatever the model writes comes back as input on every later turn, so an early recap is billed again at each step that follows.

The remedy is to ask for shorter answers in the prompt. Lowering `max_tokens` would not do it, because the model cannot see that cap.